In a planning spreadsheet for a plant-care app, one column is headed "extra cost". Several speed ideas for the app's Claude API diagnosis feature have a zero there, among them caching, streaming and a limit. The developer intends to ship every zero-cost row on Friday with no quality testing, reasoning that a change with no price has no downside.

The column answers one question only. For a latency change on the Claude API, "adds no cost" is a statement about dollars. It tells the developer nothing about whether the model still gives the same advice about yellowing leaves.

That evidence comes from the project's eval, the set of test tasks that scores answer quality. Caching, streaming and limits all need it, since workloads differ. If the app has no eval yet, each row remains a proposal, and any timing beside it carries the label "quality not checked".